Software development was picked by 61% of enterprises and 60% of mid-market companies as an area where AI agents would have the biggest impact over the coming 12 months, yet by only 41% of startups and SMBs (small and medium-sized businesses). Overall it ranked first at 57%, ahead of customer service at 55%, marketing and sales at 46%, and supply chain, logistics and operations at 44%. These expectations were recorded in the 2026 State of AI Agents Report.